**Which deployment pattern does the self-hosted sandboxes quickstart for Claude Managed Agents set up? I thought it started one process per session.**

It uses a single process. The quickstart runs one `ant` CLI worker that polls continuously and executes every session in that same process, which is the always-on plus in-process combination.

Those two labels answer the two decisions you make when deploying workers for this beta feature. One decision is how the worker claims work: always-on polling, or a handler triggered by a webhook on `session.status_run_started` (SDK workers only, not the CLI). The other is where each session runs: in process, in one shared working directory, or in a fresh sandbox launched per session.